**One schema setting is required, the same setting elsewhere does nothing**

Imagine a request to Claude, sent with an OpenAI SDK, that defines both a tool and a JSON reply format. The tool's arguments can stray from their schema, and enforcing that schema means moving to structured outputs in the native Claude API. The reply format is the opposite case: `json_object` and `text` fail with a 400 error, leaving `json_schema` as the only accepted `response_format` type. The OpenAI SDK compatibility layer ignores the setting in function calling yet requires it to be `true` in `response_format`, and that setting is `strict`.